**Q: Claude's replies in our Slack channel run way too long. Do I need an admin to change that, and will my fix affect other teams?**

No admin is needed. In Claude Tag (Claude in Slack), anyone in the channel can say how Claude should behave there, including format, tone and when to respond, and ask it to remember. That becomes channel memory:

```text
@Claude remember for this channel: keep replies to three sentences unless someone asks for detail.
```

Channel memory reaches that channel only, so other teams normally aren't affected. The exception is when Claude saves the point as a workspace note from a public channel, in which case it reaches the whole workspace. To confirm what stuck, ask Claude what it remembers about the channel.